**Q: Can a Claude for Government org have more than one Primary Owner? I always figured "primary" meant one person.**

It can have more than one. A Claude for Government organization may have up to three active Primary Owners. A Primary Owner does everything an Owner does (managing users, seats and settings in the admin portal) and can also grant or remove the Primary Owner role and change a Primary Owner's seat tier.

A regular Owner cannot grant the role. The promotion has to come from an existing Primary Owner or from a tenant administrator, though the tenant administrator route is unavailable if your organization manages its own billing account. A deactivated user must be reactivated before being promoted to Primary Owner.